**Lab Exercise: Changing a Tutor's Persona Mid-Lesson with Claude Managed Agents (Python SDK)**

*Setup.* You have a running Claude Managed Agents session, `session`, for a chemistry tutor whose primary model is Claude Mythos 5.1. The agent definition's `system` field holds the top-level system prompt, and that prompt cannot change while the session lasts. The student has finished the lecture and wants to be quizzed.

*Step 1: confirm model support.* The `system.message` event is model-gated. Claude Mythos 5, 5.1 and 5.2 and Claude Fable 5, 5.1 and 5.2 all accept it as primary models, so this agent qualifies.

*Step 2: send the event.* In Python, events go through `client.beta.sessions.events.send`, which corresponds to `POST /v1/sessions/{id}/events`. The session ID comes first, followed by an `events` list that may hold several events.

```python
client.beta.sessions.events.send(
    session.id,
    events=[
        {
            "type": "system.message",
            "content": [
                {"type": "text", "text": "Act as a quizmaster from now on."},
                {"type": "text", "text": "Ask one question at a time."},
            ],
        },
    ],
)
```

The `content` list takes between 1 and 1000 text items; this call uses two.

*Step 3: reason about the result.* The text joins the session's system context as a `role: "system"` turn. The original prompt is still in place, because the event appends and never replaces. The quizmaster instructions apply to the accompanying turn and all that follow, which is why the event suits persona changes, revised constraints and runtime-fetched context.

*Caution.* If the session is idle with `stop_reason: requires_action`, this standalone call is rejected until the pending tool events are resolved.